A computer science student has read the design for interactive interfaces delivered by Model Context Protocol (MCP) servers and wants working code to study before starting a capstone project.

SEP-1865, the proposal for MCP Apps (created 2025-11-21, Final), names two reference implementations. The first is MCP-UI, at https://github.com/idosal/mcp-ui, whose client and server SDKs support the patterns proposed in the spec. The second is the ext-apps repository, at https://github.com/modelcontextprotocol/ext-apps, which contains a prototype implementation by Olivier Chafik.

The student can turn to the MCP-UI SDKs for both the client and the server side, and read the ext-apps prototype next to the full MCP Apps specification, which is kept in that same repository. These descriptions come from a historical record of the accepted design, and protocol changes made after finalization are covered by the current specification and its changelog.